**Q: I run Kubernetes clusters. I believe the `/deploy` example command for Claude Code has a confirmation prompt and a rollback step written into it. Correct?**

Correct on both. The `/deploy` example in the plugin-dev plugin's command-development skill (anthropics/claude-plugins-official) ends with "Proceed with deployment? (yes/no)", and its rollback plan says to document the current version for rollback if issues occur.

It first lists three pre-deployment checks: that the environment's configuration exists, that the version is valid, and that the cluster is accessible:

```
3. Verify cluster accessibility: !`kubectl cluster-info`
```

Five deployment steps follow: update the deployment manifest with the version, apply the configuration to the environment, monitor rollout status, verify pod health and run smoke tests. The frontmatter sets `allowed-tools: Bash(kubectl:*), Read`.